A `base64` image source embeds an encoded image directly in a Claude Messages API request. In the Python SDK, the source carries a `media_type` and the encoded string in `data`, and a text block with the prompt follows the image block in the user message's `content` list.

```python
image1_data = "iVBORw0KGgoAAAANSUhEUgAAAAEAAAABCAIAAACQd1PeAAAADElEQVR4nGP4z8AAAAMBAQDJ/pLvAAAAAElFTkSuQmCC"

client = anthropic.Anthropic()
message = client.messages.create(
    model="claude-opus-5-6",
    max_tokens=1024,
    messages=[
        {
            "role": "user",
            "content": [
                {
                    "type": "image",
                    "source": {
                        "type": "base64",
                        "media_type": "image/png",
                        "data": image1_data,
                    },
                },
                {"type": "text", "text": "Describe this image."},
            ],
        }
    ],
)
print(message)
```